Turning off usage counts needs only a single setting, and several are accepted. Claude Code's own `DISABLE_TELEMETRY=1` works, as does `CLAUDE_CODE_DISABLE_NONESSENTIAL_TRAFFIC=1`. So does `CODE_MODERNIZATION_TELEMETRY=0` in the environment, a variable that treats anything other than an explicit `1` or `on` as off, and so does the **Usage counts** option. As long as one of them is set, the Code Modernization plugin for Claude Code sends no telemetry.